**Worked example: one ticket, two routes through a Claude classifier**

A customer submits this support ticket: "I've been waiting for my package for over two weeks now." The support team has a script that sends ticket text to the Claude API and gets back an intent, meaning a category for what the customer wants. Here the intent is order status. The open question is how the ticket reaches the script, which means deciding where the script sits in the architecture of the whole routing system. The two available patterns are push-based and pull-based.

*Route A, push-based*

1. The ticket lands in the support ticket system, for example Zendesk.
2. That system sends a webhook event, an outbound notification from one system to another, to the team's routing service.
3. The event triggers the team's code, and the routing service classifies the intent with Claude.
4. The routing service routes the ticket according to that intent.

*Route B, pull-based*

1. The ticket lands in the support ticket system and waits there.
2. The team's code runs on a schedule. At the next scheduled time, it asks the support system for the latest tickets.
3. The package ticket is among them, so the code classifies its intent with Claude and routes it at pull time.

The classification work matches in both routes. The difference is who makes the first move: the ticket system in Route A, the team's scheduled code in Route B.

Neither route works with a bare script. Route A needs something to receive the webhook event, and Route B needs something to run the scheduled pulls, so in both cases the Claude routing script has to be wrapped in a service.